`agent.tool_result`, `agent.mcp_tool_result` and `user.custom_tool_result` each mark a call `"closed"` in the Claude Managed Agents (beta) TypeScript reference custom tool loop, overwriting whatever the `states` map held for it. Every one names its call through a different field:

```typescript
case "user.custom_tool_result":
  states.set(event.custom_tool_use_id, "closed");
  break;
case "agent.tool_result":
  states.set(event.tool_use_id, "closed");
  break;
case "agent.mcp_tool_result":
  states.set(event.mcp_tool_use_id, "closed");
  break;
```

A closed call receives no further step from the loop.